`inference_geo`, set on an agent as `model.inference_geo`, fixes the geography in which model inference runs for Claude Managed Agents (beta). Its purpose is data residency. The value on the agent is not the only option, because an individual session can override it. The setting is also subject to roster uniformity, a constraint to check when the agent works with a multiagent roster.